**Choosing among the five Tavily skills in Claude Code**

The Tavily plugin for Claude Code offers five skills, each of which can be invoked directly with its own command. The right one depends on what you start with and what you want back. The capabilities below are those described in the plugin's marketplace listing.

**You have a question and no particular page in mind.** Use `/tavily-search`. It searches the web and returns LLM-optimized results.

**You already know the URL.** Use `/tavily-extract` to get clean content from it. JavaScript-rendered pages are among those it handles.

**You want a whole site saved on your machine.** Use `/tavily-crawl`, which turns entire websites into local markdown files. Crawls can be narrowed with semantic content filtering.

**You want a site's addresses.** Use `/tavily-map`. The map skill discovers all URLs on a site.

**You want a written answer with citations.** Use `/tavily-research`. It runs AI-powered research that synthesizes multiple sources into a cited report, and the citation format is configurable: numbered, MLA, APA or Chicago.

Two pairs are easy to confuse. Crawl and map both cover a full website, but crawl produces markdown files while map produces the URLs. Search and research both start from a question, but search returns results while research combines several sources into one report with its citations attached.